A real-estate listing tool is sold in several editions, each reaching Claude through a different platform. Its author keeps one list of models that write quickly and shows a "quick draft" button for those models everywhere. In some editions the listed model has no such option.

That button relies on fast mode, which delivers up to 2.5x higher output tokens per second at premium pricing on select models. One list cannot describe it, because its status (available or research preview) depends on three things: model, platform and API.

Claude Opus 5.5 shows why. It has fast mode through the Messages API on the Claude API, but is not listed on Claude Models on Google Cloud (Google managed). Claude Opus 5.6 is the reverse. Claude Opus 5 is a research preview on the Claude API only. The tool should key its list on all three values.